An email-drafting add-in trims long earlier replies before resending a conversation to the Claude API. Its C# code checked each message's role and used a `with` expression to swap in shorter content. On version 13.0.0 of the `Anthropic` package (API version `2026-10-21`), both steps need changes.

`MessageParam` is now a union of three role classes. It still exposes `Role` and `Content`, but only for reading, so the `with` expression belongs on the role's class. `TryPickUser`, `TryPickAssistant`, `TryPickSystem`, `Switch` and `Match` each hand back that class.

The role comparison changes because `Role` now holds a `MessageParamRole`, or a `BetaMessageParamRole` for beta messages:

```csharp
// Before
if (message.Role.Value() == Role.Assistant) { }

// After
if (message.Role.Value() == MessageParamRole.Assistant) { }
```

Trimming code on the beta types also needs a null check. `Content` is optional on `BetaSystemMessageParam`, which means `BetaMessageParam.Content` may be `null`.